The chief operating officer of a mid-sized insurer has been told to bring AI into the firm. She does not want to buy a model from one place, data connections from another and rollout help from a third, so she asks whether a single offering covers all of it.

Claude for Financial Services is Anthropic's offering for firms like hers. It is aimed at banks, insurers, asset and wealth managers, and fintech firms. One package brings together four things: Claude's models, apps, financial data plugins, and implementation support. Anthropic states the goal as helping firms serve clients, analyze markets, and manage risk faster.

An insurer is one of the named customer types, so the package fits her sector. Anthropic lists reviews of actuarial workbooks and regulatory filings as the insurance use, with the professional keeping control of the judgment calls.